PostgreSQL MCP is the Model Context Protocol server that the claude-automation-recommender skill, in the Claude Code Setup plugin, suggests for direct PostgreSQL database access. Its triggers are raw PostgreSQL usage without an ORM layer, database migrations for schema management, data analysis involving complex queries, and debugging data issues by inspecting the actual data. The same skill lists two more database servers: Neon MCP, best for users of Neon serverless Postgres, and Turso MCP, best for users of the Turso/libSQL edge database.